# Questions and answers: how scheduled work ends in a Claude Code session

**Do I have to clean up a one-time reminder?**
No. A request in plain language, such as `in 45 minutes, check whether the integration tests passed`, makes Claude schedule a single-fire task without `/loop`. Claude fixes the minute and hour in a cron expression, tells you when it will fire, and the task removes itself after running.

**Can Claude end a loop without being asked?**
It can in a self-paced `/loop`, meaning one started with no interval so that Claude picks each delay. When the task is complete, Claude calls `ScheduleWakeup` with `stop: true`. That call cancels the pending wakeup right away.

**Is that the only way a self-paced loop ends unprompted?**
It can also stop when an iteration finishes and Claude has not scheduled another. To get one additional iteration roughly 20 minutes later, use `CLAUDE_CODE_LOOP_KEEPALIVE`. A self-paced loop also expires 30 days after it starts.

**Does detaching from a background session end the loop?**
Not on Claude Code v2.1.295 or later. While attached and with Claude idle, two presses of `Ctrl+C` on an empty prompt detach you. A self-paced loop waiting there continues, and its next iteration begins on schedule. Press `Esc` first if you want it stopped.

**How do I remove one specific task?**
Each scheduled task has an 8-character ID that can be passed to the `CronDelete` tool. Removing unneeded tasks frees room under the session's limit of 50 scheduled tasks at once.